An insight that took multiple turns to uncover, or a correction that a human gave mid-conversation, can be carried into later sessions instead of being added to prompts and skills through manual updates. Anthropic reports that one customer's agents carry context across sessions in this way. The customer is Netflix, and the feature is memory in Claude Managed Agents.